Staring at a blank charter for a Model Context Protocol (MCP) group, Kofi has written a full page of background as his opening and suspects it is too much.

The charter template in SEP-2149 (MCP Group Governance and Charter Template, Final, created 2025-01-15; later changes not reflected) starts far shorter. First comes Group Type, stating Working Group (WG) or Interest Group (IG). Next is a Mission Statement of 2-3 sentences that names the problem space and explains why cross-cutting collaboration is needed. A WG adds the concrete deliverables it will produce, while an IG adds the discussions and knowledge-sharing it will facilitate. One IG example reads: "The Enterprise IG explores the challenges of deploying MCP in enterprise environments, gathering use cases and requirements to inform future specification work." Kofi should state the type and trim his page to three sentences at most.